`GET /v1/organizations/invites` lists a Claude Enterprise organization's invites through the Admin API, newest first, covering the `pending`, `accepted` and `expired` states. The key needs the `read:members` scope. Filtering uses `statuses[]`, passed once for every state wanted, as in `statuses[]=pending`. The Python SDK call looks like this:

```python
client = anthropic.Anthropic()

invites = client.organization.invites.list(limit=20)

for invite in invites:
    print(f"{invite.id}: {invite.email} ({invite.status})")
```